**Q: In Claude Desktop I set a wildcard `ask` on a managed MCP server and `allow` on one specific tool. Which rule wins?**

In Chat and Cowork, the exact name wins. Claude Desktop v18.57950.1 (2026-12-08) changed `toolPolicy`, the tool policy inside a `managedMcpServers` entry, so that `allow` for a tool's exact name took priority over a wildcard `ask` such as `"*"`. You can keep `"*"` at `ask` for the server and allow individual tools by naming them exactly.

The built-in Microsoft 365 connector has an added condition. An `allow` that names a tool for sending mail, changing events or posting in Teams counts if it comes from device management or the Admin Console, so deliver those particular rules through one of those two channels.